**How Claude looks up OneSignal users and delivery stats**

Looking up users, checking delivery stats and sending test messages are actions that Claude can take directly when helping with OneSignal in Claude Code. Access involves a single browser sign-in by the user, which happens the first time Claude uses the component. That component is the OneSignal MCP server, which comes bundled in the OneSignal plugin.